**Our proposal-writing Agent Skill activates properly but the results are poor every eval cycle. Do I tweak the description like I would for trigger problems?**

A different fix applies here. Updating the description is a response to declining trigger accuracy, and yours triggers fine. Consistently low output quality, where results aren't correct or useful, calls for rewriting the Skill's instructions or adding validation steps.

Make that change, then run the full evaluation suite, which a new version should pass before it is promoted. Keep track of how results move from one update to the next. If the failures persist across updates, the evaluations are signaling that the Skill should be deprecated instead of revised again.